**Hosting a Claude Code plugin marketplace outside GitHub**

A team that keeps its plugin marketplace on GitLab, even in nested subgroups, can give Claude Code the bare repository URL on `gitlab.com`. Version 2.1.232 (August 13, 2026) made such URLs clone like `github.com` ones. If authentication fails during the clone, the hint refers to the git host really in use, an improvement that came with the same GitLab marketplace support.